**My Python loop keeps printing `pending` forever: `while dream.status == "pending": time.sleep(10)`. What am I missing with Claude Managed Agents dreams?**

You never fetch the dream again, so you're rereading the response from creation. Dreams (research preview) run asynchronously, and `client.beta.dreams.retrieve(dream.id)` is what returns the current state, including `dream.status` and `dream.usage.input_tokens`.

Your condition also needs `running`, or the loop would exit as soon as processing begins. The standard Python SDK pattern:

```python
while dream.status in ("pending", "running"):
    time.sleep(10)
    dream = client.beta.dreams.retrieve(dream.id)
    print(f"status={dream.status} input_tokens={dream.usage.input_tokens}")
```

Each pass sleeps 10 seconds, replaces `dream` with a fresh copy, and stops once the status is neither of those two values.